**Troubleshooting odd cell contents in openpyxl workbooks**

Anthropic's xlsx skill for Claude explains several symptoms that show up in spreadsheets written with the Python library openpyxl.

**The cell shows `#NAME?` for a `TEXTJOIN` formula.** The function was probably written bare. `TEXTJOIN`, `CONCAT`, `IFS`, `SWITCH`, `MAXIFS` and `MINIFS` arrived after Excel 2007, and Excel stores such names with an `_xlfn.` prefix that its interface hides. Since openpyxl writes formulas into the XML verbatim, they must be typed as `_xlfn.TEXTJOIN`, `_xlfn.CONCAT`, `_xlfn.IFS`, `_xlfn.SWITCH`, `_xlfn.MAXIFS` and `_xlfn.MINIFS`.

**A cross-sheet reference evaluates to `#VALUE!`.** Check whether the sheet name contains a space. Such a name has to be quoted, as in `='Assumptions Inputs'!$B$5`.

**Formula cells read back as `None`.** A file that openpyxl has just written returns `None` everywhere when loaded with `data_only=True`, the option that reads cached values. Run the skill's `recalc.py` script first. A formula that results in `""` reads back as `None` as well.

**A date appears as `45337`, or 30% appears as `0.3`.** The formula cell has no `number_format`. Nothing infers one, so every new formula needs its own date, percentage or currency format.

**A rate displays as `1500.0%`.** The value `15` was stored under a percentage format. For financial models, unless the user or the existing file dictates otherwise, the skill formats percentages as `0.0%` and stores them as fractions, so `0.15` is the value that renders `15.0%`.